**The Bedrock client of the Anthropic Python SDK in 2024**

The Bedrock client, the Anthropic Python SDK's client for Amazon Bedrock, gained the Messages API in version 0.18.0 on 2024-03-04. Version 0.25.0 (2024-04-09) added the `copy` and `with_options` methods to it, and version 0.35.0 (2024-10-04) added a `profile` argument to the client.